`POST /anthropic/v1/memory_stores/{memory_store_id}` is the beta endpoint that updates an existing Claude Managed Agents memory store on Amazon Bedrock. A memory store is a named container for agent memories. The path identifies the store, and the JSON body carries the changes. The body has three parameters, `name`, `description` and `metadata`, and each of them is optional. An archived store cannot be updated, and such a request fails with HTTP status 400.

```
POST /anthropic/v1/memory_stores/{memory_store_id}
```